Deeper or shallower reasoning under the Claude API's adaptive thinking is requested by naming a level, not by counting tokens. A developer who wants the least thinking picks `low`, and each step up through `medium`, `high`, `xhigh` and `max` asks for more. The two highest levels are available only on models that support them. This control is the Messages API's `effort` parameter, and its place is in `output_config`, as in `output_config: {"effort": "low"}`, while the mode itself is set separately with `thinking: {"type": "adaptive"}`.